**Q: After I set `output_config` in the Anthropic Ruby SDK, I still have to parse the JSON text and check it against my class myself, right?**

You don't. When a request uses `output_config`, the structured outputs parameter that constrains Claude's reply to a JSON schema, the response is parsed and validated against your model automatically. The model here means your `Anthropic::BaseModel` class. The `Message` object has a convenience method that gives you the result:

```ruby
message.parsed_output  # Returns the parsed model instance or nil
```

One case remains for your code to handle: the method returns either the parsed instance or `nil`. Check for `nil` before you read fields from the value, and you can drop your manual parsing step.